The typescript-lsp plugin, Anthropic's TypeScript/JavaScript language server plugin for Claude Code, lists eight supported file extensions in its README:

- `.ts`
- `.tsx`
- `.js`
- `.jsx`
- `.mts`
- `.cts`
- `.mjs`
- `.cjs`

These are the file types for which typescript-lsp provides code intelligence features such as go-to-definition, find references, and error checking. The plugin is part of the `claude-plugins-official` repository on GitHub.